After switching on automatic summaries for a browser agent that processes travel bookings, a backend developer notices that his bill stays high and his prompt cache hits have dropped. His loop still sends every message it has ever collected.

Anthropic's May 13, 2026 computer use guidance describes this trap. When the Claude API runs a server-side compaction (beta), it replaces pre-compaction content on its own side, while the client's local `messages` array still holds the full history.

Resending that history has two costs, Anthropic warns. He pays for tokens the server no longer needs. And his rolling-buffer pruner, the code that swaps older screenshots for placeholders in batches, works on a different slice of messages than the server sees. That mismatch can break the cache-stable prefix, the opening stretch of the request kept byte-identical so the cache hits. The fix is to drop everything before the compaction marker locally before the next turn.